# Questions and answers: fast mode and cache diagnostics on Claude

**Which platforms have fast mode?**
The first-party Claude API, Google Cloud Vertex AI and Microsoft Foundry have it. Neither AWS option does: it is absent from both Amazon Bedrock and the Anthropic-operated Claude Platform on AWS.

**Does fast mode need a beta flag?**
That depends on the model.

| Model | Beta | Price | Notes |
|---|---|---|---|
| Claude Opus 5.5 | None | $8 / $40 | On Foundry, hosted on Azure only |
| Claude Opus 5 | `fast-mode-2026-02-01` in Messages API requests | $10 / $50 | Research preview on the first-party Claude API |

**How is Claude Opus 5.5 fast mode reached on Foundry?**
It comes as its own deployment, `claude-opus-5-5-fast`, separate from a regular Claude Opus 5.5 deployment.

**Can Claude Opus 5.5 run in fast mode on Vertex AI?**
No. Vertex AI limits fast mode to Claude Fable 5.2 and Claude Mythos 5.2, joined by Claude Opus 5.6 only if the Fast Mode docs page lists it for Vertex.

**Does Claude Opus 5.6 have fast mode?**
Assume that it does not, unless the Fast Mode docs page lists the model.

**Is cache diagnostics also free of beta headers?**
Yes. Cache diagnostics, a diagnostic feature for prompt caching, is generally available on the Claude API. A request turns it on by including the `diagnostics` object.

**Does cache diagnostics run wherever fast mode does?**
The two overlap for certain only on the Claude API. Vertex AI has fast mode on some models but no cache diagnostics, and Bedrock has neither feature. Foundry and Claude Platform on AWS are unconfirmed for cache diagnostics because its docs page doesn't list them, so a developer should test it on those platforms before relying on it.